**Requirements for permission relay in Claude Code**

Permission relay forwards tool approval prompts to a channel, an MCP server that pushes events into a Claude Code session. Claude Code v2.1.234 and later sends permission requests only to servers it registered as channels for that session, so relay sits behind the same session opt-in and organization controls as message delivery. The server must be opted in with `--channels` or the development flag, and it must declare the permission capability, shown here in TypeScript:

```ts
capabilities: {
  experimental: {
    'claude/channel': {},
    'claude/channel/permission': {},
  },
  tools: {},
},
```

Declare it only if the channel authenticates senders. Channels are in research preview.